In a database-migration agent, one model does the work and consults a second model on hard decisions. The developer upgrades the working model from Claude Fable 5 to Claude Fable 5.2, leaves Claude Opus 5.5 as the consultant, and gets a 400 error.

This setup is the advisor tool, which is in beta: the working model is the executor and the consulted one is the advisor. A Claude Fable 5.2 or Claude Mythos 5.2 executor accepts only those two models as its advisor. Advisors that a Claude Fable 5 executor accepts, such as Claude Fable 5 and Claude Opus 5.5, return a 400 error with a Claude Fable 5.2 executor. Change both names in the same deploy: when the executor becomes `claude-fable-5-2`, set the advisor's `model` to `claude-fable-5-2` or `claude-mythos-5-2`.